A landscape designer archived a Claude project for a client's garden when the work paused for winter. The client has just called to restart, and she is thinking about building a fresh project and uploading the plant lists again. Unarchiving saves that effort, since the project comes back as it was, with its project knowledge intact.

She has two routes. From the archived projects tab on the Projects page (claude.ai/projects), she locates the project, clicks the three dots ("..." button) in the upper right corner, and selects "Unarchive" from the menu. Alternatively, she navigates to the archived project itself, clicks the three dots in the upper right corner, and confirms that she wants to unarchive it.